**How do I list every copy of Claude Code my shell can see?**

List all `claude` binaries in PATH, the directories your shell searches for programs. On macOS or Linux:

```bash
which -a claude
```

In Windows PowerShell:

```powershell
where.exe claude
```

An empty result looks different per platform. On macOS or Linux, `claude not found`, a `no claude in` line, or no output at all means no `claude` is on your PATH. On Windows, the equivalent message is `INFO: Could not find files for the given pattern(s).`

If the check turns up multiple Claude Code installations, keep only one, because duplicates can cause version mismatches or unexpected behavior. The native install is the recommended one to keep.